**Onboarding memo: how we read `requires_action` on self-hosted sandboxes**

Welcome to the team. Our Claude Managed Agents sessions run on self-hosted sandboxes, where a worker on our own host claims work items, and that changes how you treat one stop reason.

Every `session.status_idle` event on a session's stream carries a `stop_reason.type`. You will see `end_turn` for normal completion, `retries_exhausted` for a terminal failure, `budget_reached` for a pause at the spend cap, and `requires_action` when the agent waits for an event from the client. The ordinary response to `requires_action` is to send the tool confirmation or custom tool result the agent needs and stay in the stream loop.

On a self-hosted sandbox, check first that there is something to answer. Three kinds of call count:

- an `agent.tool_use` whose `evaluated_permission` is `'ask'`
- an `agent.mcp_tool_use` whose `evaluated_permission` is `'ask'`
- an `agent.custom_tool_use`

If none is outstanding, the worker failed the work item it claimed. A loop that simply runs `continue` here would wait forever, so report the failure to someone who can act on it.

The typical cause is an error mounting a memory store. It is logged only on the worker host, so start with that machine's logs. After you repair the host, put the work back in the queue by sending an interrupt. With the TypeScript SDK:

```ts
await client.beta.sessions.events.send(session.id, {
  events: [{ type: 'user.interrupt' }],
})
```